# Design note: who owns each Claude Tag setting

A team that manages Claude Tag through the Anthropic Terraform provider has to decide which settings live in code and which people may edit by hand. The Claude Tag API behind the provider is in beta and available only to Claude Enterprise organizations.

**Scope.** The configuration uses all three Claude Tag resources. `anthropic_beta_claude_tag_slack_workspace` holds workspace settings. `anthropic_beta_claude_tag_slack_channel` covers each channel's setup, settings, and removal. `anthropic_beta_claude_tag_bundle_target` attaches Bundles to channels or workspaces.

**Identity.** The Claude Tag provider block sets `organization_id` to the Claude Enterprise organization's ID, found in claude.ai under **Settings > Account** while that organization is active, and uses an Enterprise Admin API key from it. A key from another organization trips the organization pin, which stops the provider. The team's Claude Console organization is a separate one, so it gets its own provider block through the provider's multiple identities.

**Drift.** Changes made in Slack or claude.ai to `enabled`, `instructions`, `model`, `environment_id`, or `guest_policy` last until the next apply, which restores declared values and clears omitted ones. There are two ways to handle this:

- **Code owns the settings.** An organization owner turns on Claude Tag read-only mode, which stops most outside changes and still lets the provider work.
- **People own a setting.** The resource's `lifecycle` block lists it, as in `ignore_changes = [settings.instructions]`, so outside edits survive. This gives no protection on the first apply.

**Reporting.** To show what is in effect for a channel, the single-channel data source is read with `include_inherited = true`, which returns post-inheritance settings in place of stored ones. Its `find_one_by` argument locates the `slch_` ID from Slack's IDs.